Whether the file exists yet decides how host-side code writes to a Claude Managed Agents memory store (public beta). For a file that is not there, the code names the location it should occupy, such as `/preferences/formatting.md`, and calls the path-addressed operation, `memories.create`. For a file that is already stored, the code identifies it by its `mem_...` ID and calls `memories.update`, which changes that memory. The Python SDK exposes the pair as `client.beta.memory_stores.memories.create` and `client.beta.memory_stores.memories.update`.